**1,000 deployments, per-minute cron, up to 10 seconds of delay**

Up to 1,000 deployments per organization, cron precision of one minute, and a start that can come as much as 10 seconds late: these are the figures that the skill.md of Anthropic's Sentry triage quickstart gives for scheduled Claude Managed Agents deployments. To verify that a new schedule will trigger at the intended times, look at the `deployments.create` response, where `schedule.upcoming_runs_at` lists the coming runs. The quickstart's `deploy.py` script prints that value after creating the deployment.